"The moat is execution speed" is one CTO's view of what startups now compete on, since in his words "nobody really has a moat anymore." The same executive contrasted two architectures. A fixed workflow was like a train on a rail, fast until something went wrong and flipped it. An adaptive agent was like an experienced driver with a GPS and a goal, able to find a way out of detours and obstacles. The speaker, quoted in an Anthropic customer story, is Genspark's Kay Zhu, and the driver stands for Genspark's Super Agent.